# Detach Bundle (Claude Tag, Claude API beta)

Detach Bundle is a beta organization endpoint for Claude Tag in the Claude API. It detaches a Bundle from a Slack channel or from a Slack workspace. The request names the Bundle by its `capp_` identifier and the Bundle Target by its `btgt_` identifier, and it is sent as an HTTP DELETE under `/v1/organizations/claude_tag/bundles`. A successful call returns an object confirming that the Bundle was detached.